A team that keeps its code on its own GitLab or Bitbucket Data Center server can still have Claude work on its pull requests: Claude Code supports connecting a trusted server of either kind to `/ship` and `/steward`, which send it your saved credentials. Four setups rule this out: HIPAA-ready organizations, Claude apps gateways, cloud providers, and Claude API keys. A company on GitHub Enterprise skips this connection and signs in through GitHub CLI 2.63 or later instead:

```
gh auth login --hostname <host>
```